**Measuring behavior and output in a Claude organization**

Estimated time saved, MCP writes, conversations, file operations, designs created and PRs created describe what a Team or Enterprise organization produces with Claude. In usage analytics, these appear on the Overview page under "What are the results?". Other questions concern working habits: what a skill costs per use and how often it is used, or how many people use connectors and how many read and write actions occur. Those answers are under "How are they using Claude?", together with adoption level, product stickiness and the beta view "How agentic is their work?".